A charity's grant-reporting tool uses about 20 million input tokens and 2 million output tokens a month on Claude Fable 5, and the treasurer wants to see alternatives. Reports are generated overnight.

At base prices per million tokens (input / output), Claude Fable 5 is the costliest of these five:

| Model | Price | Monthly cost |
| :---- | :---- | :---- |
| Claude Fable 5 | $10 / $50 | $300 |
| Claude Fable 5.2 | $8 / $40 | $240 |
| Claude Opus 5.6 | $4 / $20 | $120 |
| Claude Sonnet 5.6 | $2 / $10 | $60 |
| Claude Haiku 5.5 | from $0.10 / $0.50 | from $3 |

The totals assume equal token counts on each model. Separately, Batch API requests cost 50% less on both input and output, so sending the same work to Claude Fable 5 through the Batch API would bring $300 down to $150.